The use case for dynamic workflows in Claude Managed Agents is breadth. The feature fits jobs that are too wide for a single agent, and two typical shapes are working through hundreds of documents and drawing on many sources. With dynamic workflows, the agent handles such a job by running many agents in phases as a background workflow run. The agent's `multiagent` configuration turns it on with `workflows: {type: "enabled"}`.